Mei-Ling, a data librarian, browses a large folder exposed by a Model Context Protocol (MCP) server and sees only some of the entries that she knows are there. She suspects that the server lost files.

She is more likely looking at the first page. In the MCP Inspector CLI, `resources/directory/read` requires `--uri` and returns one page at a time. The next page comes from passing the previous page's `nextCursor` value back through the optional `--cursor`:

```bash
mcp-inspector --cli node build/index.js --method resources/directory/read --uri <uri>
mcp-inspector --cli node build/index.js --method resources/directory/read --uri <uri> --cursor <nextCursor>
```

The other resource methods are simpler. `resources/list` and `resources/templates/list` need no companion flags, and `resources/read` requires `--uri` to say which resource to read.